**Q: We have a big Python codebase calling the Claude API, and I'm worried that grepping will miss spots when we go from `anthropic` 0.x to 1.x. Is there a more reliable way to find what breaks?**

Use a type checker alongside your searches. Almost every edit this upgrade requires is mechanical, and `pyright` or `mypy` will flag nearly all of them. The order matters: install `anthropic` 1.x first, then run the checker.

Compare its output with the list of call sites you found by searching. The checker catches nearly everything, but not all of it, so keep the text search too. HTTP mocks and tracing that patch `httpx`, for instance, silently stop seeing SDK traffic because 1.x uses `httpx2`.